**Q: I heard the tool runner is something Anthropic never brought to PHP. Is that still true?**

That belief is out of date. Version 0.7.0 of the Anthropic PHP SDK (anthropic-sdk-php), released on 2026-03-16, added a tool runner, which was introduced as a beta feature.

The same release included two other additions worth knowing. It added structured output helpers for messages, and it moved the thinking display setting (named thinking-display-setting) to general availability. If your installed version is 0.6.0 or earlier, it predates the beta tool runner and the structured output helpers, and upgrading to 0.7.0 or later is the fix.